**I'm new to Claude Code. It can apparently publish output as a web page. How do I turn that off?**

That feature is the Artifact tool, which publishes session output as a private web page on claude.ai. The Boolean setting `enableArtifact` controls it. Setting it to `false` switches the tool off for every session that the settings file applies to:

```json
{
  "enableArtifact": false
}
```

By default the key is unset, and then the tool simply follows your account's availability. You can put the key in a user, project, local, or managed settings file. An easier route for yourself is to turn off the **Artifacts** row in `/config`, which writes this key to your user settings.